**Two `evaluated_permission` fields on one event. Which wins if they disagree?**

They don't disagree. On a Claude Managed Agents tool-use event whose `evaluation.type` is `auto` (the policy where the server evaluates each call), the nested `evaluation.evaluated_permission.type` always equals the event's top-level `evaluated_permission`. The shapes differ: the top-level field is a string (`"allow"`, `"ask"` or `"deny"`), while the nested one is an object with a `type` and, for `ask` and `deny`, a `reason_code`.

```json
{
  "evaluated_permission": "ask",
  "evaluation": {
    "type": "auto",
    "evaluated_permission": { "type": "ask", "reason_code": "indeterminate" }
  }
}
```

You can branch on the top-level value and open the nested object when you want the reason code.